Twice a year, a board game publisher holds an internal hackathon, and dozens of repositories appear overnight in its `acme-labs` GitHub organization. Listing each one so that Claude can help from Slack never keeps pace.

One wildcard entry in a Claude Tag Bundle handles it. A Bundle gives Claude GitHub access wherever it is attached in Slack, and an `owner/*` entry such as `acme-labs/*` covers every repository that Claude's GitHub App reaches in that organization, including ones the App reaches later. The Claude Tag API, a beta for Claude Enterprise organizations only, accepts such entries in a Bundle's repository lists.

Narrowing the grant afterward has two consequences. Once named repositories replace `acme-labs/*`, the list no longer covers repositories that the App reaches later. The replacement also counts as adding those repositories, which organizations with restricted changes can't do.